**The semantic tool search process**

Semantic tool search, as implemented in the Claude Cookbook's Python recipe "Tool search with embeddings", runs in three steps once the tools have been embedded as vectors:

1. **Embed the query.** Claude's natural-language search request is converted into the same vector space as the tools.
2. **Calculate similarity.** Cosine similarity, a measure of how close two vectors are, is computed between the query vector and each tool vector.
3. **Rank and return.** Tools are sorted by similarity score and the top N matches are returned.